Stable endpoints of the Claude API come with a deprecation period, but code that works with dreams (asynchronous jobs that reorganize a memory store) cannot count on one. The shapes of the requests it sends and the responses it parses may shift without that period. This volatility comes with research preview, the current stage of the Dreams API.